If a reply should get straight to the answer with no preamble, Claude Haiku 5.5 has to be asked for that in the system prompt. If the model needs a reminder of context, or has to pick up an interrupted reply, that text belongs in the user message, for example: "Your previous response was interrupted and ended with `[previous_response]`. Continue from where you left off." These techniques stand in for assistant prefill, the final assistant turn in Messages API `messages` that Claude Haiku 5.5 does not accept.